# Field Guide: Six Lines from `prefix_diff.py`

On Claude API models with preserved thinking, a replayed `thinking` block verifies only if the conversation before it is unchanged. The diff script `prefix_diff.py` compares two requests and prints what differs. Each line below leads to a pattern, the word that the API's diagnosis header also uses.

**`messages[i] (user) content[j] (tool_result) changed at char N`** means `tool_results_rewritten`. Truncation is probably running over earlier turns. Its sibling, `content[j] (tool_use) changed`, means `tool_use_rewritten`, and the suspects are input normalizers or `to_dict` on tool calls.

**`messages[i] (user) content[j] (text) removed`** or **`inserted`** is the inject-then-strip bug (`reminder_stripped`, `history_block_stripped`, `block_inserted`). A per-turn text block went into a user turn and vanished on the next request, or it was added late. Search for regexes that remove reminder tags.

**`messages[i] (system) changed`** or **`removed`** is `system_block_rerendered` or `system_blocks_stripped`. The transcript store likely discards mid-conversation `role: "system"` messages, which must be saved and replayed verbatim.

**`content[j] (image) changed`** can be `image_url_resigned`, kind `media_content_changed`. Inspect URL re-signing and re-uploads, keeping in mind that bytes are compared and URL strings are not.

**`! messages[i] re-sent with a different set of thinking blocks`** has several usual sources: a filter on `type == "thinking"`, a serializer that drops unknown block types or empty `thinking` blocks, a hand-rolled stream parser that loses the `signature_delta`, or a strip-and-retry that records nothing.

**`messages[i..j] removed`** or **`replaced by 1 message(s)`** can arrive with pattern `unknown` and kind `blocks_removed` or `blocks_replaced`. The history got shorter in a way the API does not name more precisely, or several edits coincided. Read the attribution lines and apply the truncation or compaction fix.